A museum membership portal's back end fetches the published login configuration and hands its JWT library the whole list of supported signing algorithms, reasoning that anything listed must be fine. It also has no key source set yet.

Verifying the signature on a Sign in with Claude ID token, the signed JWT that describes the user, takes two inputs. The first is Anthropic's public keys, which are at the `jwks_uri` in the discovery document. The second is a single permitted algorithm, the one that the portal's app uses. That is ES256 unless the app was switched to RS256. The library shouldn't accept every algorithm that the discovery document lists.

A portal that never changed the setting points its library at `jwks_uri` and allows only ES256. Sign in with Claude is a Beta Service, so endpoints, parameters, and behavior can change.